`group_skill_sharing_enabled` and `inline_visualizations_enabled` are Boolean settings in the response of the Compliance API endpoint `GET /v1/compliance/organizations/{organization_id}/settings`. `group_skill_sharing_enabled` reports whether members can share skills and plugins with groups. `inline_visualizations_enabled`, which matches the admin setting "Inline visualizations", reports whether Claude can show interactive charts and diagrams in a conversation.